The transparency log that Anthropic keeps for Access Transparency (beta, Compliance API) does not exist at the moment the feature is enabled. It is created when the first Access Transparency event is recorded for the organization after enablement. Before that first event, all of the transparency log endpoints respond with `404`. An organization can therefore have Access Transparency switched on and still have no log to read.